Turbine maintenance planners at a wind farm operator filled one claude.ai project with a large number of sessions. To retire it, a developer wrote a small function that sends one delete request and exits. It worked on tiny test projects and left the real one standing.

The request goes to Delete project in the Compliance API, available to Claude Enterprise organizations with a Compliance Access Key that includes `delete:compliance_user_data`. In the new projects experience, a project with many sessions can need several calls before it is removed.

The function should loop until it gets a 200, which means the project is gone. It repeats with backoff after a timeout or 5xx, waits at least `retry-after` seconds after a 429, and stops whenever the response carries `x-should-retry: false`. Sessions deleted by earlier calls stay deleted.